**Comparing the components of Claude Code's extension layer**

Anthropic's May 14, 2026 article "How Claude Code works in large codebases" compares seven components by when they load and by the confusion Anthropic most often sees with each.

| Component | What it is | When it loads | Common confusion |
|---|---|---|---|
| CLAUDE.md | Context file read automatically | Every session | Holding reusable expertise that belongs in a skill |
| Hooks | Scripts run at key moments | Triggered by events | Prompting for things that should run automatically |
| Skills | Packaged instructions for task types | On demand, when relevant | Loading everything into CLAUDE.md instead |
| Plugins | Bundled skills, hooks, MCP configs | Always available once configured | Letting good setups stay tribal |
| Language server protocol (LSP) | Real-time code intelligence | Always available once configured | Assuming it is automatic |
| MCP servers | Connections to external tools and data | Always available once configured | Building them before the basics work |
| Subagents | Separate Claude instances | When invoked | Exploring and editing in one session |

Two rows carry qualifications. LSP is reached through the plugin layer, and it needs setup: a code intelligence plugin for the language plus the matching language server binary. Once running, it lets Claude Code search by symbol and receive only references to that symbol, whereas grep on a common function name in a large codebase returns thousands of matches.

Subagents are a delegation capability rather than a configured extension point. Each is an isolated Claude instance with its own context window that accepts a task, completes it and hands only the final result back to the parent. With the harness (the ecosystem built around the model) in place, some teams have a read-only subagent map a subsystem into a file so the main agent can edit with the full picture.